**New to this: I want Claude to remember a user's project notes the next time they open a chat. Is there a tool for that?**

Yes, the memory tool in the Claude API fits this need. It lets Claude store and retrieve information across conversations through a directory of memory files. Claude can create, read, update and delete files there, and the files persist between sessions.

For project notes, that means Claude can write a file during Monday's conversation, read it in a new conversation on Thursday, revise it when plans change, and delete it once it's obsolete. The files live under a `/memories` directory. Memory is a client-side tool, so your own implementation controls where those files are actually stored.